**Does token counting on the Claude API take `drop_block`? Separate header?**

Yes to the setting, and no separate header. Claude API token counting accepts `thinking.block_binding.prefix_mismatch_behavior` under the beta header that Messages requests use for it:

```text
anthropic-beta: thinking-binding-controls-2026-08-01
```

The thinking settings look like this:

```json
{
  "thinking": {
    "type": "adaptive",
    "block_binding": {
      "prefix_mismatch_behavior": "drop_block"
    }
  }
}
```

This matters on models with preserved thinking, such as `claude-opus-5-6`, where a thinking block is invalid once the content before it has changed. A count request can otherwise hit the 400 error "The block is bound to a different conversation". With `"drop_block"`, the API discards the invalid blocks instead of returning that error. The API doesn't store the setting between requests, so include it each time.